About 3,500 words, excluding Sources, is the guide ceiling for a drug competitive map, yet no competitor and no cited figure may be cut to reach it. The savings have to come from elsewhere: skipping familiar background, confining minor standard-of-care drugs and Level 3 and 4 programs (two of the four levels assigned to competitors) to a single bullet or table row, and leaving tabulated facts out of the prose. Claude receives this instruction in the synthesis phase of the asset-comps workflow in `anthropics/life-sciences`.